After running a Claude Code installer on Windows, the way to tell that it worked is to see a version number such as `2.1.211 (Claude Code)` printed in the terminal. It makes no difference whether the PowerShell installer or the CMD installer did the job. Start a new terminal first, rather than staying in the window where the install ran, and then enter:

```powershell
claude --version
```